Contextual retrieval, a technique for RAG (retrieval-augmented generation) pipelines from Claude Academy's "Claude with Amazon Bedrock" course, works one chunk at a time. A chunk is one of the pieces a document was split into. For each chunk, you send Claude two inputs together: the chunk's text and the original document. What comes back is a short snippet of text that situates that particular chunk within the document.